**Fixing chunks that are cut off from their document**

Splitting a document into chunks leaves every piece disconnected from the wider text around it. In a retrieval-augmented generation (RAG) pipeline, where chunks are stored and later searched, this is a fundamental problem for accuracy. A developer building RAG with Claude who wants to restore the link between a chunk and its document can apply a technique designed for that purpose. Its name is contextual retrieval.